A tool result from an SDK MCP server could be lost after a reconnect, or reach a different call than the one it belonged to. The Claude Agent SDK for TypeScript shipped a fix for this in 0.3.326 and withdrew it in 0.3.327. Over the same two releases, the identifier on requests to these servers went from number to string and then returned to number. Code written against 0.3.326 that expects a string sees a number again on 0.3.327 in the JSON-RPC `id` field.